**When to ask Salesforce about hosted MCP server availability**

Connecting Claude Desktop to Salesforce relies on an MCP server that Salesforce hosts. For one kind of org, an admin should get confirmation from Salesforce that its hosted MCP servers are offered before registering Claude Desktop as an agent, adding the marketplace or creating the MCP server entry. The orgs that call for this confirmation are those running on Salesforce Government Cloud.